**Q: We haven't settled on pay yet. Am I right that Claude's job-post-builder skill is told to leave the salary out rather than guess a number?**

You're right. When compensation isn't provided, the `gotchas.md` file for job-post-builder, part of Anthropic's small-business plugin, tells Claude to omit the range from the job post entirely. In the offer letter, Claude uses a bracketed placeholder:

```
[ANNUAL SALARY — confirm with HR]
```

Writing something like "USD 120,000–USD 150,000 DOE" when no range was given is the file's example of what not to do. The skill's instruction is explicit, "Don't invent a range," and the stated reason is that invented compensation figures create legal and HR liability.